**Exact JSON to register the reply-capture hook on a Claude Code self-hosted test runner?**

Merge this block into `~/.claude/settings.json` on the runner host:

```json
{
  "hooks": {
    "Stop": [
      {
        "hooks": [
          {
            "type": "command",
            "timeout": 10,
            "command": "\"$CLAUDE_CONFIG_DIR/hooks/e2e-stop-hook-capture.sh\""
          }
        ]
      }
    ]
  }
}
```

It registers a command hook on the `Stop` event, which fires when Claude finishes a turn. The script it calls is saved as `~/.claude/hooks/e2e-stop-hook-capture.sh`, made executable, and writes each turn's final reply to a file for your test script. Add the block before starting the runner, because `~/.claude/` is snapshotted once at startup, and use it on test runners only. Self-hosted environments are in public beta on Team and Enterprise plans.